`prompt_id`, `prompt`, `tags`, `stop_reason`, `status`, `grade` and `model` are the fields carried by every row of `results.jsonl`, the per-case results file in an eval built with `/claude-api build-eval` for a Claude app. `prompt` holds the full text of the input. `tags` is a list whose order matters, since the first entry groups the cases. Beyond these, a row includes whichever side-channel metrics the user chose to track for the eval, for example `latency_s` or `usage`.